### Avoiding an early exit from a custom tool stream

Leaving the stream at the first idle event can abandon a Claude Managed Agents session that is still waiting for something from your client. A Python loop that handles custom tools checks why the session went idle before it stops reading:

```python
for event in stream:
    if event.type == "session.status_idle":
        if event.stop_reason.type != "requires_action":
            break
```

The loop ends on any other stop reason. It keeps streaming for the one that marks a session waiting on the client, `requires_action`.